**Returning readable text alongside JSON from a Python MCP tool**

Suppose a Model Context Protocol (MCP) tool has built a Pydantic object and also wants its own formatting for the text the model reads. Returning the model alone would send its JSON as the text. To control both, the tool wraps the formatted string in `TextContent`, dumps the object with `model_dump(mode="json")`, and passes the two to `CallToolResult`. This works in the Python MCP SDK 2.4.0 or higher.

```python
forecast = Forecast(latitude=latitude, longitude=longitude, periods=[...])
return CallToolResult(
    content=[TextContent(type="text", text="\n---\n".join(format_period(period) for period in forecast.periods))],
    structured_content=forecast.model_dump(mode="json"),
)
```

`format_period` is the weather server's helper for formatting one period.